**Trimming and measuring what is sent to Claude**

As a conversation with Claude gets longer, tool results and thinking blocks from earlier turns pile up in its history. Removing chosen material of this kind as the history expands is the job of context editing, available in the Messages API. A developer may also want to know how many tokens a message contains before submitting it to Claude, and Claude Platform answers that question with its token counting feature.